YAML frontmatter in `SKILL.md`, the file at the top level of every custom Agent Skill uploaded to the Claude API, has to satisfy rules for two fields. For `name`, the limit is 64 characters, drawn only from lowercase letters, numbers and hyphens, with no XML tags and neither of the reserved words `anthropic` and `claude`. For `description`, the text cannot be empty, cannot exceed 1,024 characters, and cannot include XML tags.